While testing a chemistry homework helper, a developer notices that a prompt declined by every backup model never triggers his "all models failed" exception handler.

That is how client-side fallback behaves. This beta SDK middleware for the Messages API, which is code running around each request, reacts to a refusal by sending the original request to the next model in the developer's list. It continues until one model answers or the list ends. When every model declines, the caller receives the last refusal, not an error.

```python
from anthropic import Anthropic, BetaRefusalFallbackMiddleware

client = Anthropic(
    middleware=[BetaRefusalFallbackMiddleware([{"model": "claude-opus-4-8"}])],
)
```

With this Python client, a refused call to `client.beta.messages.create` on `claude-opus-5-5` is retried on `claude-opus-4-8`. If that attempt is refused as well, the call returns that refusal. His app should therefore inspect the returned response for a refusal before showing it to a student.